When an MCP client is identified by `https://app.example.com/oauth/client-metadata.json`, its hostname, `app.example.com`, should be shown prominently as a defense against phishing. Extra warnings are worth considering for domains that are new, unknown or localhost. Both pieces of advice come from SEP-991, the Model Context Protocol proposal created on 2025-07-07 that adopted OAuth Client ID Metadata Documents, a registration method in which the client ID is an HTTPS URL pointing to a JSON file of client metadata.